**Q: MCP sampling messages: whose job is checking the content, client or server?**

Both. In Model Context Protocol version `2026-07-28`, the client and the server SHOULD each validate message content in Sampling, the feature that lets a server request LLM generations through a client. The recommendation is addressed to both parties, so it doesn't shift to one side alone.

As for what a message looks like, it MUST have a `role` of `"user"` or `"assistant"` and a `content` field holding one content block or an array of them. A text block has this form:

```json
{
  "type": "text",
  "text": "The message content"
}
```

Other block types are `image`, `audio`, `tool_use` and `tool_result`. Sampling is deprecated as of `2026-07-28`, and existing implementations SHOULD migrate to LLM provider APIs.